Each Claude model has its own minimum cacheable prefix, a token count that the prompt must reach before Claude API prompt caching stores it. Depending on the model, that count lies between 512 and 4096 tokens. A `cache_control` marker, which sets the breakpoint where the cached prefix ends, can't override the limit. When the marked prefix is shorter than the model's minimum, the request goes through without an error, nothing is written to the cache, and the usage data reads `cache_creation_input_tokens: 0`.